**I call `requestDisplayMode` as soon as my MCP App loads and Claude ignores it. What am I doing wrong?**

Claude refuses a `fullscreen` request unless there was a recent click or key press in the view, which is the rendered instance of your app's UI. Give the view a button such as `<button id="expand">`, and make the call directly inside a click or key handler. In this TypeScript, `app` is your MCP Apps SDK `App` instance:

```ts
const expandButton = document.querySelector<HTMLButtonElement>("#expand")!;

expandButton.addEventListener("click", async () => {
  const { mode } = await app.requestDisplayMode({ mode: "fullscreen" });
  console.log(`Claude set the display mode to ${mode}`);
});
```

After a recent click or key press, Claude opens the view in the side panel next to the conversation, where the mode is also `fullscreen`. Where the panel can't open, the view opens full screen if Claude offers that mode.